**Connecting an in-chat widget to its host and MCP server**

An interactive widget shown inline in a Claude conversation needs code in two places: the browser, where the widget runs, and the MCP server behind it. Messages travel in both directions, and the messaging is persistent. According to the `apps-sdk-messages.md` reference in Anthropic's `build-mcp-app` skill (part of the `mcp-server-dev` plugin in anthropics/claude-plugins-official), one package covers both halves. Server code takes the `registerAppTool` and `registerAppResource` helpers from it, and browser code takes the `App` class. That package is `@modelcontextprotocol/ext-apps`.